**`rbac_groups.create` and `rbac_groups.list`**

`client.beta.organization.rbac_groups.create(**params)` is the beta method in the Anthropic Python SDK that creates an RBAC (role-based access control) group. It sends POST /v1/organizations/rbac_groups and returns a `BetaRBACGroup`. Its companion, `rbac_groups.list(**params)`, sends GET to the same path and returns the organization's groups as `SyncPageCursor[BetaRBACGroup]`. Neither method takes a group ID as a positional argument.

```python
# client is an SDK client; the dicts hold request parameters
group = client.beta.organization.rbac_groups.create(**create_params)
groups = client.beta.organization.rbac_groups.list(**list_params)
```